A tax adviser joins a buyout late and hears that the team has not settled whether to purchase the target's shares or its assets. The deal lead asks whether the choice could really move the numbers they are modeling with Claude.

The returns-analysis skill in Anthropic's anthropics/financial-services repository says it can. Among its important notes, the skill states: "Tax considerations (asset vs. stock deal, 338(h)(10) election) can materially affect after-tax returns". It names two examples, the choice between an asset deal and a stock deal, and a 338(h)(10) election, and it ties the effect to returns measured after tax.

The note is a caution for private equity returns modeling. The repository's README states that nothing in it constitutes investment, legal, tax or accounting advice, and that its agents' work is drafted for review by a qualified professional, so the structuring question stays with the adviser.